Showing users a half-completed result is the risk when an application ignores why a Claude API response ended. Server tools run in a loop on Anthropic's side that allows a limited number of iterations, and Claude may still be working when the limit arrives. The response then lacks `stop_reason: "end_turn"` and reports incomplete work with `stop_reason: "pause_turn"` instead.